**How should I lay out the requests in a Claude Message Batch so caching has the best chance of kicking in?**

Two structural rules help. First, put identical `cache_control` blocks, the markers that flag content for prompt caching, in every Messages request in the batch, not only in some of them. Second, design the requests to share as much cached content as possible. For example, if each request asks a different question about one long document, give them all the same system messages with that document marked `"cache_control": {"type": "ephemeral"}`, and let only the user message change. These steps raise the likelihood of hits without guaranteeing them, because caching in the Message Batches API is best-effort.